Darius builds reporting tools for a logistics company. His agent writes finished reports, and he wants them to land in the company's S3 bucket, each job in a folder of its own, without a copy script that runs afterward.

In Managed Agents on Amazon Bedrock (beta), the Create Session request can mount an S3 folder into the sandbox through a `resources` entry of type `s3_mount`:

```json
"resources": [
  {
    "type": "s3_mount",
    "s3_uri": "s3://acme-agents/outputs/{session_id}/",
    "region": "us-east-1",
    "mount_path": "/mnt/outputs",
    "mount_as": "read_write",
    "is_output": true,
    "description": "The finished claim report"
  }
]
```

`read_write` makes the mount writable, `is_output` marks it as the place for finished work, and `{session_id}` is replaced by the session's ID. If the request has `initial_events`, the session is created even when the sandbox does not start. A failed mount is reported in `session.error` events, and the accepted messages are kept, so Darius should not send them again.